The admin sign-in of Claude Platform's `ant` CLI produces an access token with the `org:admin` scope for the Admin API, the programmatic interface for managing an organization's members, workspaces, invites and API keys. Its reach is wider than that of a usual sign-in. A usual sign-in works in one workspace, whereas an admin sign-in can make changes across the whole organization. The commands in the procedure also unset `ANTHROPIC_API_KEY` and export `ANTHROPIC_AUTH_TOKEN`, so run them in a shell that you keep for administration.